# Hooks in Claude Code: Definition and Anatomy

A hook in Claude Code is a shell command that you define and that Claude Code runs at a specific point in its lifecycle. The defining property is deterministic control. An action attached to a hook always happens at that point; it does not depend on the language model deciding to run it.

That property suits three broad jobs: enforcing a project's rules, automating repetitive chores, and connecting Claude Code to tools you already use. Common examples include formatting a file after it is edited, validating or blocking a command before it executes, sending a notification when Claude needs input, and injecting context when a session starts.

## How a hook is written

Hooks live in a settings file under a `hooks` object. Each key in that object is the name of an event. The value is an array of entries, and every entry has a `matcher` plus its own `hooks` array of objects with a `type` and a `command`. This macOS example raises a desktop notification:

```json
{
  "hooks": {
    "Notification": [
      {
        "matcher": "",
        "hooks": [
          {
            "type": "command",
            "command": "osascript -e 'display notification \"Claude Code needs your attention\" with title \"Claude Code\"'"
          }
        ]
      }
    ]
  }
}
```

The word `hooks` appears at two levels: the outer object is keyed by event, and the inner array lists the commands to run.

The same shape serves formatting. Placed in the array for the `PostToolUse` event, the following entry matches `Edit|Write`, extracts the path of the edited file with `jq`, and passes it to Prettier:

```json
{
  "matcher": "Edit|Write",
  "hooks": [{ "type": "command", "command": "f=$(jq -r '.tool_input.file_path') && npx prettier --write --ignore-unknown \"$f\"" }]
}
```